**The count_tokens request body on four cloud platforms**

The request body of Claude's beta count_tokens method has one shape on Amazon Bedrock, Claude Platform on AWS, Google Cloud (Anthropic managed) and Microsoft Foundry. It holds `messages`, `model`, a `system` array of text blocks, a `thinking` object whose `type` is `adaptive`, and `tools` entries that each have a `name` and an `input_schema`. On Amazon Bedrock the `model` value below becomes `anthropic.claude-opus-5-5`.

```json
{
  "messages": [{"content": "Hello, world", "role": "user"}],
  "model": "claude-opus-5-5",
  "system": [{"text": "Today's date is 2024-06-01.", "type": "text"}],
  "thinking": {"type": "adaptive"},
  "tools": [
    {
      "input_schema": {
        "type": "object",
        "properties": {
          "location": {
            "description": "The city and state, e.g. San Francisco, CA",
            "type": "string"
          }
        },
        "required": ["location"]
      },
      "name": "name"
    }
  ]
}
```